**How to inject credentials into an agent's HTTPS traffic with a TLS-terminating proxy**

Use this procedure when a Claude Code or Agent SDK agent runs in a container and must call arbitrary HTTPS services with credentials it should never hold, and you don't want to write a custom tool for each one. A TLS-terminating proxy decrypts each request, inspects or changes it, and then re-encrypts it before passing it on. It covers any HTTP-based service, but you take on the extra work of managing certificates.

1. **Run the proxy outside the agent's container.**
2. **Install the proxy's CA certificate in the agent's trust store.** This is what makes the agent trust the certificates that the proxy presents.
3. **Point `HTTP_PROXY` and `HTTPS_PROXY` at the proxy** so that traffic is routed through it, substituting your proxy's address:

```bash
export HTTP_PROXY="http://localhost:8080"
export HTTPS_PROXY="http://localhost:8080"
```

All three steps are required.

After that, check which programs the agent will run. Most common tools, including curl, pip, npm and git, honor `HTTP_PROXY` and `HTTPS_PROXY`. Some programs skip the variables and open direct connections, so their requests never pass through the proxy. Node.js `fetch()` is one example, since it ignores both variables by default. On Node 24 and later you can turn on support with one more variable:

```bash
export NODE_USE_ENV_PROXY=1
```

That setting is specific to Node 24+, so other programs that bypass the variables need a different way of being routed to the proxy.